**What's the HIPAA status of Claude's thinking between tool calls, and which endpoint does that status cover?**

Interleaved thinking, in which Claude reasons about a tool result before its next call or answer, is HIPAA eligible. The endpoint named for its data handling eligibility is `/v1/messages`, the Messages API endpoint, and no other endpoint is listed as applicable.

That same endpoint scope covers both of the feature's data handling statuses, HIPAA and zero data retention. The two differ in one respect. Zero data retention eligibility comes with restrictions for Covered Models, a category of models that Anthropic defines, while the HIPAA status is stated as eligible with no such note attached.